**Q: I was told a word limit in the prompt and `max_tokens` on the advisor tool are interchangeable. True?**

They do different jobs. For the advisor tool (beta on the Messages API, type `advisor_20260301`), a request such as "Advisor: please keep your guidance under 80 words" is a soft limit that the advisor model can exceed. Ask for roughly 80 percent of your true ceiling, so 80 words if you can tolerate 100. This approach biases the advice toward brevity without risking a cut in mid-thought.

Setting `max_tokens` on the tool definition (minimum 1024) is a hard ceiling on the advisor's thinking plus text per call. Choose it when cost or latency needs a guaranteed bound. You can also use the two together.